**Q: I assumed the Messages API kept my chat history on its side, so each follow-up would only send the new question. Why do my requests keep getting bigger?**

Each Messages API request carries the entire conversation again: every message from the user and every reply from Claude so far. A turn is one user message together with Claude's reply to it. After ten turns, most of a request is text that Claude already read on an earlier turn.

Prompt caching addresses this repetition. Your app still sends the full list of messages, but Claude doesn't have to read the earlier text again from the start, so each turn is faster and cheaper. You turn it on with one setting in the request, `cache_control`, and each response shows whether caching worked.